Web scraping is among the functions a developer can bring into Claude Code by attaching a server. Claude Code accepts such additions through its built-in client for MCP, short for Model Context Protocol, and the MCP ecosystem has servers for many common development tools and services. The one that supplies scraping of the web is called firecrawl-mcp-server.